A Go developer is adding, by hand, an attribute that carries a credential to the Anthropic Terraform provider. He marks it so that it is masked on screen and assumes the work is done.

The provider's REVIEW.md states that a credential must not reach the state file or a saved plan. `Sensitive` alone only hides a value in plan output, and Terraform still stores it. Hand-written code that adds an attribute carrying a credential must therefore make it write-only.

The required shape has two parts, where `<name>` stands for the attribute's base name:

- a `<name>_wo` attribute with `WriteOnly` set, which carries the credential
- a `<name>_wo_version` sibling, which says when to send the credential again

He replaces his masked attribute with that pair so that the credential stays out of state and saved plans.